A developer of an astronomy homework helper needs one compact answer for a planning meeting: how far does quality slip from English across the languages Anthropic has measured?

Anthropic publishes zero-shot Global-MMLU scores for 14 non-English languages, each given as a percentage of the same model's own English score. The spread per model is:

| Model | Lowest | Highest |
| --- | --- | --- |
| Claude Fable 5.2 | 98.5% | 99.8% |
| Claude Opus 5.6 | 97.2% | 99.6% |
| Claude Sonnet 5.6 | 95.0% | 99.2% |
| Claude Haiku 5.5 | 87.0% | 98.1% |

Yoruba is the lowest on every model. Spanish is the highest, tied with Brazilian Portuguese on Claude Haiku 5.5. The scores use adaptive thinking at the `max` effort level. Each row shows how evenly one model performs across languages, and the rows are not a ranking between models.